Files extracted from a Claude Code plugin's MCP bundles are removed in two ways. The first is at uninstall: whenever the plugin's options and secrets are deleted, files extracted by v2.1.326 or later go too, except while another plugin uses an identical bundle. The second is automatic cleanup, which removes leftovers after no session has used them for the `cleanupPeriodDays` period. The directory where these extracted files live is `~/.claude/plugins/mcpb/`.